**The `/webhook` handler in the Zoom plugin's RTMS bot example**

The `/webhook` route is an Express handler in the RTMS (Real-Time Media Streams) bot example of the Zoom plugin, a partner-built Claude plugin in anthropics/knowledge-work-plugins. It works in three steps. First it checks the signature using the `x-zm-signature` and `x-zm-request-timestamp` headers and returns 403 when the check fails. Next it sends 200 at once, since Zoom expects a 200 within 3 seconds. Only afterwards does it process the event asynchronously.

```javascript
app.post('/webhook', express.json(), async (req, res) => {
    const signature = req.headers['x-zm-signature'];
    const timestamp = req.headers['x-zm-request-timestamp'];
    if (!verifyWebhookSignature(req.body, signature, timestamp)) {
        return res.status(403).send('Invalid signature');
    }
    res.status(200).send();
    const event = req.body;
    // process event
});
```